**Reaching other systems and reacting to session events**

Giving Claude access to tools and data that live in a different system takes a Model Context Protocol connection, which a Claude Enterprise plugin includes as an MCP server component. Letting Claude run a command-line program is a separate need, covered by the CLI component. A third need is an action that fires with nobody starting it, whenever a session event occurs, for instance just before Claude uses a tool. The component for that is a hook. Each is one of the six component types a plugin can contain.